More agents per engineer on average, together with increasingly sophisticated accelerated PR approval, make the number of CI jobs grow exponentially, according to Sachin Malhotra. He calls this the AI exponential. Accounting for it is the first difference he lists when imagining a return to October 2025, the month by which Anthropic's test selection system was already showing strain. The point appears in his September 14, 2026 article "Agentic coding is straining CI," which covers how Anthropic scaled its test impact analysis service.